**Keeping a message from reaching the wrong endpoint**

To ensure a message goes only to the session it was addressed to, Claude Code inspects the target session's inbox socket before delivering anything to another session on the same machine. If the socket can't be confirmed as the addressed endpoint, nothing is delivered and the send is refused on the sending side. In most cases no fix is required. When Claude was the sender, its tool result contains the words `Refusing to send:` followed by the failed check, as in `Failed to send to api-worker: Refusing to send: reply target is a symlink`.